**A header for each exported conversation**

Daniel builds an internal viewer for his company's Claude chats. He wants a banner above each transcript showing the title, the owner, the dates and a link back, and a few banners are rendering with a blank title.

One call to the Claude Compliance API's Get chat messages endpoint (`GET /v1/compliance/apps/chats/{claude_chat_id}/messages`) supplies the banner. Beside `chat_messages`, the response returns chat-level metadata: `id`, `name`, `created_at`, `updated_at`, `deleted_at`, `href`, `model`, `organization_uuid`, `project_id`, `tags` and `user`. The link is `href`, the URL to view the chat in claude.ai. `project_id` may be null.

For the blank titles, Daniel should check `deleted_at`, which is the deletion timestamp, or null if the chat is not deleted. The chat's `name` is empty when `deleted_at` is set, so his viewer can show "Deleted chat" and that timestamp in place of the title.